Claude Code and tools like it are credited with three capabilities in Anthropic's Code Modernization Playbook, where they are discussed in connection with transforming legacy systems. The playbook says that such tools understand context across entire codebases. It adds that they preserve critical business logic during migrations and that they generate comprehensive documentation where none previously existed.